**Decision guide: which kind of debate preparation to ask Claude for**

Claude supports several kinds of debate preparation. The right request depends on what you need to fix.

**You have a position but have not tested it.** Ask Claude to build a debate practice simulator as an interactive artifact, a tool that it creates in the conversation. Claude researches the strongest views opposed to yours and builds a practice environment from them, where you defend your case and get feedback immediately.

**You have practiced and some answers fell short.** Ask Claude to review each weak point from the session and explain four things: why it was weak, which flawed assumption you made, how a skilled debater would have exploited the gap, and what a stronger version would sound like.

**You expect certain questions and want answers ready.** Ask for response cards, which are concise prepared answers that you practice until they feel natural. Based on your position, Claude can predict the 5-10 topics or questions you are most likely to face and help draft replies, such as 30-second answers that use evidence and don't sound rehearsed.

**Your opponent tends to derail the argument.** Ask Claude to simulate the tactic. It can play out emotional appeals, false equivalencies and moving goalposts, then show you how to redirect without appearing defensive or dismissive.

The weak-point review depends on an earlier practice session, since it works from the responses you gave there. All three of the later requests can continue the same conversation in which Claude built the simulator.